**Meeting minutes: tuning the tutoring app's Claude settings**

*Topic.* The math tutoring app streams answers from Claude Fable 5.2 (`claude-fable-5-2`) over the Claude API, with thinking, the reasoning step that comes before an answer.

**1. Thin explanations.** Priya reported that some proofs skipped steps, and she proposed adding "think step by step" to the prompt. Marco objected: prompts should start without that line, because thinking does the job already. The group agreed on the order of remedies. Effort, which sets how many tokens Claude spends on the whole response, goes up first. Steering the thinking from the prompt comes second, if answers are still shallow.

**2. Side effect of higher effort.** Marco noted that once effort reaches `high` or more, Claude Fable 5.2 thinks ahead of almost every reply, so nearly all streams could open with thinking text before the answer appears.

**3. Time to the first word.** The app never shows reasoning to students. Lena suggested the `display` value `"omitted"`, under which the API sends no thinking text before a streamed answer, so the answer can start earlier. Approved.

**4. Budget.** Priya asked whether item 3 would offset the cost of item 1. It won't. `display` only changes how much reasoning the developer sees, and the full thinking is billed under every value.

**5. Debugging.** Lena asked whether another `display` value would expose the raw thinking in staging. None of the values does.

*Actions.* Marco raises effort to `high` and rechecks the proofs. Lena sets `display` to `"omitted"`. Priya leaves the cost forecast without any saving from item 3.